**Q: I've used the Messages API for a long time, and there I detect refusals from `stop_reason` alone. I ported that habit to Claude Managed Agents and test only `stop_reason.type`. That's sufficient, right?**

No, that check can miss refused turns. On the Messages API, `stop_reason: "refusal"` is the right thing to test. Claude Managed Agents differs: a refusal can show in `stop_reason.type` or in `stop_details.type`, and either field can be the sole sign of it.

Testing only `stop_reason.type` misses a turn where just `stop_details.type` says `refusal`. Switching to `stop_details.type` alone has the opposite gap. Requiring both fields to match would miss both of those cases. When you handle the `session.status_idle` event, read the two fields and treat the turn as refused if at least one of them is `refusal`.